**Checking a text's token count before embedding it with Voyage AI**

A developer who wants to know how many tokens a string contains does not have to embed it first. Two steps in Python give the number: create a Voyage AI client, then hand it a list that holds the text.

```python
import voyageai

vo = voyageai.Client()
total_tokens = vo.count_tokens(["Sample text"])
```

Here `total_tokens` receives the count for "Sample text". This answer comes from the frequently asked questions of the Claude Cookbooks guide to Voyage AI embeddings, and the method that does the work is the `voyageai` client's `count_tokens`.